L'Oréal is the subject of a Claude Platform customer case study titled "L'Oréal advances conversational analytics with Claude." The case study describes L'Oréal as the world's largest cosmetics and beauty company. It operates in over 150 countries and holds a portfolio of 37+ international brands across skincare, haircare, makeup and fragrance. The company is positioning itself as a Beauty Tech leader, an approach that combines research and innovation with AI, data and digital capabilities.